**Code review: handling tool calls from the Claude API in Python**

This change handles traditional tool calling with the Anthropic Python SDK's beta Messages client. `tool_functions` maps tool names to Python functions, and `messages` is the conversation history.

```python
if response.stop_reason == "tool_use":
    block = response.content[0]
    result = tool_functions[block.name](**block.input)
```

**Comment 1: the first block may be text.** A stop reason of `tool_use` says that tools were requested, and the response can still contain prose. In the baseline run of the Claude Cookbook's Programmatic Tool Calling tutorial (November 24, 2025), `claude-sonnet-4-6` began with "Now let me get the Q3 expenses for all engineering team members:" and stopped with `tool_use`. Check each block's type.

**Comment 2: there can be many calls.** That same response contained 9 blocks, one of text and then eight `get_expenses` requests. The mock tool accepts an `employee_id` and a `quarter`, such as `{"employee_id": "ENG001", "quarter": "Q3"}`, so covering ENG001 through ENG008 took one call each. Loop over all blocks.

**Comment 3: match results by ID.** The tool name cannot tell eight `get_expenses` calls apart. Every `tool_use` block has its own ID starting with `toolu_`, such as `toolu_01Wu8LLTT2sKTTqpVwGT65Lj`, and each `tool_result` block must repeat it in `tool_use_id`.

Suggested revision:

```python
from anthropic.types import ToolUseBlock
from anthropic.types.beta import BetaToolUseBlock

if response.stop_reason == "tool_use":
    messages.append({"role": "assistant", "content": response.content})
    tool_results = []
    for block in response.content:
        if isinstance(block, (BetaToolUseBlock, ToolUseBlock)):
            result = tool_functions[block.name](**block.input)
            tool_results.append({
                "type": "tool_result",
                "tool_use_id": block.id,
                "content": str(result),
            })
    messages.append({"role": "user", "content": tool_results})
```

The revision records the assistant turn first, then sends all results in a single user message.